**Reviewing a Go PR that sets `MaxIdle` to `new(time.Duration)` on `EnvironmentWorker`. What does that do?**

It turns the idle limit off. `MaxIdle` controls how long a self-hosted worker for Claude Managed Agents (beta) waits while a session is idle before it finishes with that session, and the default is 60 seconds. If the author wanted a longer wait and not an unlimited one, five minutes in Go is `anthropic.Ptr(5 * time.Minute)`.

The other SDKs write both values differently. Python takes `max_idle=300` for five minutes and `None` to disable the limit. TypeScript sets `maxIdleMs` to `300_000` for five minutes and to `0` to disable it.

Ask why the limit is being removed, too. Idle time with a `requires_action` stop reason never counts toward it in any of the three SDKs, so that case needs no change.